A Claude Desktop version number that begins with 18 follows the numbering that came with v18.19841.1 on 2026-12-01. Two builds shared one set of release notes: some computers first received 18.19841.0 with Claude Code 2.1.332, while 18.19841.1 shipped with Claude Code 2.1.334. For a computer coming from 6.28899.6 or an older version, the update carried more than those notes listed, because the changes in 7.37095.0 arrived along with it.